**Q: My Compliance API script reads the Activity Feed fine. Now I want it to fetch files and projects too. Same permission?**

No, those are separate scopes on an Enterprise Admin API key. The Activity Feed is what `read:compliance_activities` gives you. Files and projects sit under `read:compliance_user_data`, which also covers chats, artifacts, session transcripts, organization users, group members, and user preferences (that last one is in beta).

For a script that reads both the feed and the content, the key needs both scopes. Each of them works only while the Compliance API is on, which your working Activity Feed calls suggest is already the case.